**Basic RAG as a baseline: the pipeline and its vector store**

Retrieval Augmented Generation (RAG) lets Claude draw on a knowledge base, codebase or other document corpus when it answers. The Claude Cookbook's Contextual Retrieval guide, published September 13, 2024 and written in Python, begins with the simplest version so that later techniques have a baseline to be measured against. It calls this version basic RAG and notes that many in the industry call it "Naive RAG". The pipeline has three steps:

1. Documents are chunked by heading, so that each chunk contains only the content under one subheading.
2. Each document is embedded, meaning its text is converted into a vector.
3. Cosine similarity is used to retrieve the documents that help answer the query.

A class named `VectorDB` supports this pipeline, and it has three responsibilities. For embedding generation, it passes text chunks to Voyage AI's embedding model and receives vectors. For storage and caching, it writes those vectors to disk so they are not computed again, which saves both time and API costs. For similarity search, it returns the chunks most relevant to a query by cosine similarity.

`VectorDB` is deliberately small. It holds its vectors in memory and serializes them with pickle, a choice made because the code stays easy to understand and the database needs no external dependencies. That choice is meant for working through the guide: for production use, the recommendation is to consider hosted vector database solutions. Because the class follows the same interface patterns as production solutions, replacing it later is easy.